On her train commute, Fatima often thinks of a fix she'd like started, or wonders how a job on her office workstation is going. She has only her phone, so she has been emailing reminders to herself.

Claude Code on mobile is designed for starting and monitoring tasks while away from a computer, through the Claude app for iOS and Android. It gives her two routes. For a task that should run in the cloud, she can use a cloud session from the Claude app. For work on her own machine, she uses Remote Control, which lets the mobile app start or drive a session while Claude runs locally in the CLI, Desktop, or VS Code. Remote Control is set up by running `claude remote-control` or `/remote-control`.